**Absent, empty and malformed-HKCU managed sources**

Three states of a managed settings source don't make Claude Code refuse to start, unlike a managed file, MDM plist or HKLM value that can't be parsed as a JSON object:

* An absent file, profile or registry value is not a failure, and Claude Code runs without that source.
* An empty managed settings file counts as `{}`.
* A malformed value in the user-writable HKCU registry key never blocks launch. It is reported as a notice in `/status` and `claude doctor`.